**Q: I keep sending half-written prompts in the Claude Desktop Code tab because I hit Enter out of habit. Can I make Enter add a new line instead? We're on a third-party deployment.**

Yes. For third-party deployments, where Claude Desktop is deployed with a third-party provider, v18.35363.2 (2026-12-04) added a Keyboard shortcuts page in Settings. It is present where the Code tab is on. On that page you can make Enter start a new line in Code, and you can also change shortcuts or turn them off.

To open the page directly, press Cmd+/ on macOS, or Ctrl+/ on Windows and Linux. The release also noted that default shortcuts follow the keyboard layout.